# Troubleshooting: `IP validation failed` in an MCP tunnel

**Applies to:** the MCP tunnel stack in Claude Enterprise, on Helm or Docker Compose.

**Symptom:** `mcp-proxy`, the stack component that connects to MCP servers, logs `IP validation failed` for one of your servers.

**Background:** The proxy can connect only to the IPv4 addresses in `upstream.allowed_ips`. Left unset, that list is `10.0.0.0/8`, `172.16.0.0/12` and `192.168.0.0/16`.

**Check first:** Confirm that the address is legitimate. An address in a Kubernetes Service range outside RFC 1918 is one such case. If the address isn't legitimate, don't allow it.

**Avoid:** `0.0.0.0/0` and `disable_ip_validation`. IP validation protects the proxy against server-side request forgery, and either one removes that protection.

**Fix:**

1. Choose the narrowest range that covers the server. List it together with each private range that your other servers use, since your list replaces the defaults.

   ```yaml
   upstream:
     allowed_ips:
       - 10.0.0.0/8
       - 100.64.12.0/22   # example: a cluster Service range outside RFC 1918
   ```

2. Merge the lines into the configuration. On Helm, indent them under `gateway.config` in `values.yaml`. On Docker Compose, put them at the top level of `config/mcp-proxy.yaml`. If an `upstream` key already exists, add `allowed_ips` to it and don't create a second one.

3. Apply the change. A running install needs this step after every edited setting. If you deploy with Argo CD or `kubectl apply`, use the Helm instructions unless an instruction names your tool.

**If other servers fail afterward:** Check whether their ranges are in the new list. The example above no longer allows `172.16.0.0/12` or `192.168.0.0/16`.